**Q: Is the 17.3 hours figure in Anthropic's Code Modernization Playbook a monthly number, from Anthropic's own research?**

No on both counts. The number is weekly, and Anthropic's Code Modernization Playbook attributes it to McKinsey. According to McKinsey, as the playbook cites it, the average developer spends 17.3 hours each week dealing with technical debt, bad code and maintenance tasks like debugging and refactoring instead of building. The playbook uses the figure to open its discussion of decreasing developer productivity, one of three trends that it says are blocking digital transformation. Anyone quoting it should credit McKinsey and note that it describes the average developer.